# Questions and answers on `user_define_outcome`

These questions concern the `anthropic_beta_deployments` data source in the Anthropic Terraform provider, which is in public beta. The data source lists deployments, and each deployment's `initial_events` are the events that every session receives immediately after it is created. The `user_define_outcome` event is one kind of initial event.

**Which attributes does the outcome event expose?**
There are three under `items.initial_events.user_define_outcome`, and all are read-only: `description` (String), `max_iterations` (Number) and `rubric` (Attributes).

**Where is the task itself written?**
The task specification is in `description`. That string states what the agent should produce.

**What does `max_iterations` count?**
It counts eval→revision cycles, and its value is the number of cycles before giving up. The default is 3, and the maximum is 20.

**How is the result graded?**
The `rubric` attribute says how to grade the outcome. A rubric takes one of two forms, a file reference or text. For the file form, `rubric.file.file_id` is the ID of the rubric file. For the text form, the rubric is in `rubric.text.content`.

**Does a text rubric follow a required format?**
The content may be plain text or markdown. The grader treats it as freeform text.

**Can these values be set through the data source?**
No. Everything under `items` is read-only, so `anthropic_beta_deployments` reports a deployment's description, iteration count and rubric without accepting them as arguments.